**Q: We pay for the Claude Enterprise seats, so I figured any app an employee signs in to with their Claude account is effectively tied to the company. True?**

It isn't. When a user on a Team or Enterprise plan signs in to another app with their Claude account (a beta feature), the link between that app and the Claude account belongs to the user, not to the organization. Several related limits apply to owners: they don't see a list of the apps users signed in to, and they can't turn the feature off or restrict it to certain apps. Removing the person from your organization also leaves those links in place and doesn't close their accounts with the apps, so each app needs separate off-boarding.